**Settings > Account: checking the Primary Owner**

Settings > Account is where members of a Claude Team or Enterprise organization can usually check who their Primary Owner is. There is one exception. If the organization has set an internal help contact, Settings > Account shows that contact instead, and members can ask the contact who the Primary Owner is. Setting a help contact doesn't change who the Primary Owner is.